`verified_domains`, `identity_providers`, `organization_creation_blocked`, `connector_domain_guard_enabled` and `centralized_management_enabled` are five settings in the response of `GET /v1/compliance/organizations/{organization_id}/settings`, the effective organization settings endpoint of Anthropic's Compliance API. All five describe the whole parent organization, and they are returned only to API keys that are not restricted to a single organization. Two of them, `organization_creation_blocked` and `connector_domain_guard_enabled`, are true only while the parent organization has a verified domain.